**Hebbia**

Hebbia is an AI platform for knowledge work that is built on Claude. Anthropic's case study on the company is titled "Hebbia helps knowledge workers save thousands of hours with Claude." According to Anthropic's summary of it, Hebbia serves over a third of the top 50 asset managers, as well as Tier 1 investment banks and law firms.